You are partway through responding to a compromised Claude Enterprise MCP tunnel, and a step tells you to verify certificates and tokens before continuing. Do the verification then, and afterward return to that very step and carry on from it. Any tunnel that has already failed this verification can be left out of a second pass. The routine that you step into and back out of this way is **Check each tunnel**.